**Porting a consult-another-model feature between APIs**

A tutoring app already lets Claude ask another model for guidance through the Messages API. The developer is moving it to Claude Managed Agents (beta) and wonders where her usage cap goes and why her parser sees no result blocks.

The advisor, a model consulted mid-turn for strategic guidance, exists on both surfaces. On the Messages API it is a server tool. In Managed Agents it is the `advisor` setting in the agent's `multiagent` block, and it differs in two ways.

**Configuration:** the setting has no `max_uses`, `max_tokens`, or `caching` fields. She supplies only `{"type": "enabled", "model": "claude-opus-5-6"}`. Prompt caching on the advisor's side is automatic.

**Delivery:** advice comes through thread events, not `advisor_tool_result` blocks. Her parser should look for `agent.thread_message_received` on the event stream.

On Amazon Bedrock, Managed Agents doesn't offer advisor models.